When an MCP server's OAuth sign-in carries no `resource` parameter, only the requested scope decides which API the token targets. An administrator of Claude Desktop on 3P who uses Entra ID therefore spells the scope out completely, in the form `api://<app-id>/<scope>`, and checks that it points at the server's own app. A scope belonging to a different app is not refused: the server gets a token intended for that app. This situation arises when a `managedMcpServers` entry turns on `oauth.omitResource`, and the full value goes in `oauth.scope`.